Custom sandbox images for self-hosted Claude Managed Agents have to clone the session's repositories before the worker, the process that runs tools such as `bash`, is started. An image that skips this step is the thing to suspect when a repository is missing and the session shows no error. A clone that was attempted and failed looks different, because it leaves a `session.error` event that states what went wrong. The script that your image must run for the cloning is `cma-with-repositories`.